**Will my Managed Agents agent be told when a site is off the allowlist, or do things just go missing?**

That depends on which web tool it uses. In Claude Managed Agents (beta), an environment with `limited` (deny-by-default) networking applies its `allowed_hosts` list to both `web_fetch` and `web_search`, and they react differently to a host that the list does not match. A `web_fetch` call for a URL on such a host returns an error result to the agent. `web_search` omits results from such hosts.

When search results look thin, check the entries. Matching is exact for bare hostnames, so `example.com` does not match `www.example.com`, while `*.example.com` matches every subdomain but not `example.com` itself.